**Strict tools: is the input always safe to execute?**

*My understanding from Claude Opus 5.5 is that strict tool use means I can run the call straight away. Same on Claude Opus 5.6, on both the Claude API and Bedrock?*

Add a check first. On Claude Opus 5.6, a response rarely fails to match your schema, and it can then carry the stop reason `schema_enforcement_failed`. Claude Opus 5.5 never returns that value, so older code has no branch for it. It applies to both strict tool use and structured outputs.

Read the stop reason and handle this failure before you run the tool call or parse the JSON. Amazon Bedrock reports the mismatch as an error, so handle it in your error path there.